Getting into some code bases used to take days or weeks, by one engineer's account, and with AI coding agents he could jump into them and contribute things he "just could not do before." He offered this as an example of problems newly within his reach, alongside being more productive overall. The engineer was Niklas Gustavsson of Spotify, Chief Architect and VP of Engineering, describing his own experience in an Office Hours interview with Claude Code creator Boris Cherny.